Two files matter at the start of the Rust MCP (Model Context Protocol) weather server: one lists dependencies and the other contains the server code. They are `Cargo.toml` and `src/main.rs`, in that order. Both live in a Cargo project named `weather`. To create that project and enter its folder, run `cargo new weather` and then `cd weather`. No platform-specific variation is needed, as Windows, macOS and Linux all use this same pair of commands.